**Q: Honestly, are Claude Code hooks worth the bother? My CLAUDE.md already says things like "always format after editing," and that mostly works.**

"Mostly" is the gap that hooks close. An instruction in CLAUDE.md is a request, and Claude will usually follow it. A hook is deterministic code that Claude Code runs at a fixed point in its loop, so it turns a rule that Claude usually follows into one that it always follows.

There is a cost: you spend a little effort up front registering the hook in a settings file and, for some hooks, writing a script. The return comes on long runs that nobody is watching, the first time a hook catches something there. For your formatting rule, the usual place is a PostToolUse hook, which fires after a successful tool call.